**Our bank is looking at Claude in Bedrock. Does Anthropic recommend one standard way to design agents for finance?**

Not a single one. Chapter 05 of Anthropic's financial services guide to building autonomous AI agents, titled "Architecture patterns and agentic system design", says that financial institutions implementing Claude in Bedrock can pick among several proven architecture patterns. Each is designed for a different set of organizational needs and a different level of maturity. The guide treats the patterns as blueprints for deployment, covering a range that begins with simple proof-of-concept implementations and extends to enterprise-wide AI ecosystems. The chapter describes two of them by name: the single-agent deployment model and multi-agent orchestration.